A mobile puzzle app is being shelved for a year, and its lone backend developer is writing a shutdown checklist. One line reads "download the tamper-evident access history before it disappears," and another says to remove the daily check.

Both lines can go. When an organization stops using Access Transparency on Claude Platform, Anthropic deletes nothing from its transparency log, the signed, append-only record of Access Transparency events (in beta, read through the Compliance API). The same endpoints keep serving the log, so the developer leaves `axt-verify`, Anthropic's open-source verifier, on its existing schedule.

If the app comes back and the organization enables Access Transparency again, no second log is started. The original one continues, and a consistency proof, which shows that the current log still extends an earlier signed checkpoint, spans the inactive stretch.